A developer who uses Claude in development, staging, and production environments, or for several different use cases, works with both an overall organization and individual API keys. To serve developers in that position, Anthropic added an abstraction layer for the organization and its keys to the Anthropic API Console. That layer, announced on September 10, 2024, is the Workspaces feature.